**Yesterday our admin resumed an agent that risk detection had auto-paused, and today it's paused again. I thought resuming cleared it for good. This is self-hosted Claude Managed Agents.**

Resuming isn't permanent. An administrator resumes a paused agent by clicking **Resume** on the agent's page in the console, but the next risk detection check can pause it again.

Each pause stops all of the agent's running sessions, blocks new sessions, and ends the sandboxes of all its sessions, and **Resume** doesn't bring those sandboxes back. To see what was flagged, open the **Risk detection** page and select the risk and then a session. The console shows the finding, the evidence, and a recommended fix.